**Making an embedded interface look native to Claude**

For an MCP App to feel like part of Claude, its CSS can point at values that the host client supplies. The app, an interactive interface shown in the conversation, gets these values automatically in the form of CSS custom properties and reads them with `var()`:

```css
.card {
  background: var(--color-background-secondary);
  border-color: var(--color-border-primary);
}
```

Properties such as `--color-background-secondary` and `--color-border-primary` are called style variables.